**Flattening an array column**

Array handling is uneven across warehouses: Redshift's support is limited, and MySQL's native support is limited enough that arrays are often stored as JSON. Where flattening is available, the function name changes with the engine. Databricks/Spark SQL calls `EXPLODE(array_column)`. Snowflake calls `FLATTEN(array_column)` and reads each element through `value`. PostgreSQL and BigQuery both call `UNNEST(array_column)`. Anthropic's knowledge-work-plugins repository records these points in `references/sql-dialects.md`, a file in the data plugin's data-context-extractor skill.